**A report that ends mid-sentence**

Imagine a long report from the Claude Messages API that breaks off partway. The application saves the partial text, then rebuilds the conversation as three messages: the user's original prompt, the saved text in the assistant role, and a user turn asking for the remainder. The trigger for this is the stop reason `max_tokens`. Requests that enable the Resumable Messages beta should not rely on it, because text can go missing. An Anthropic Python SDK sketch, where `text_so_far` holds the saved output:

```python
if response.stop_reason == "max_tokens":
    messages = [
        {"role": "user", "content": prompt},
        {"role": "assistant", "content": text_so_far},
        {"role": "user", "content": "Please continue from where you left off."},
    ]
```